A tech lead named Tomás asked his agent to analyze an auth module, and it proposed a refactor to JWT. A teammate then asked whether OAuth2 would be better. Tomás has been copying the analysis into a new prompt by hand so that the JWT discussion survives.

Session forking in the Claude Agent SDK fits this need: it is the way to try an alternative approach without losing the original thread. A fork is a new session that starts with a copy of the original session's conversation history, so the auth analysis is already in context.

Tomás forks the analysis session with the prompt "Instead of JWT, outline how OAuth2 would work for the auth module". Afterwards he resumes the original session ID with "Continue with the JWT approach". Two session IDs now point at two separate histories, one for each design.